The Langfuse plugin for Claude Code draws on two resources when Claude is asked to help with a Langfuse task. It automatically fetches the latest Langfuse docs, and it uses the `langfuse-cli` to interact with the user's Langfuse instance. Langfuse is the open-source LLM engineering platform for tracing, prompt management and evaluation.